A treasury analyst finds that the dollar value recorded for a crypto payment differs from the amount on the invoice it pays. She wants the invoice to close fully.

The `tres-invoice-bill-matching` skill, in the TRES Finance plugin for Claude Code, aligns a transaction's fiat value with the TRES `setManualFiatValue` mutation:

```graphql
mutation AlignFiat($id: String!, $newFiatValue: String!, $currency: String) {
  setManualFiatValue(id: $id, newFiatValue: $newFiatValue, currency: $currency) { success }
}
```

Here `id` is the sub-transaction ID, `newFiatValue` is the invoice's `origAmount` as a string such as `"123.45"`, and the currency is `"usd"`. The skill marks this mutation's arguments as ones to verify at runtime, since argument shapes can drift; `introspect` and `build_query` serve for schema discovery.

The skill tells Claude never to run it without a clear yes. If the analyst declines, the match still proceeds, but the invoice may stay partially paid.